**One error handler for a server-held conversation**

A podcast studio's show-notes agent uploads only each new turn and lets the Claude API keep the rest. Its catch block sees several different failures labeled `invalid_request_error` and can't tell them apart.

The agent uses message threads, a Messages API beta (header `message-threads-2026-08-12`). The field to branch on is `error.details.error_code`:

| `error_code` | Status | `error.type` |
| --- | --- | --- |
| `thread_not_found` | 404 | `not_found_error` |
| `thread_fingerprint_mismatch` | 400 | `invalid_request_error` |
| `thread_already_continued` | 400 | `invalid_request_error` |
| `thread_continue_in_flight` | 400 | `invalid_request_error` |
| `thread_unsupported_request` | 400 | `invalid_request_error` |

All five come back before the model runs. The handler has no token usage to record, because the request consumed none. The thread is unchanged, and so is its expiry time, so a rejected request doesn't extend the thread's life.